# How to Write Footnotes with the pitch-deck Skill

The pitch-deck skill belongs to the Pitch Agent plugin in Anthropic's anthropics/financial-services GitHub repository. It fills investment banking PowerPoint templates with data from files such as Excel workbooks and CSVs, and it sets one format for slide footnotes.

**Step 1: Write the Sources line.** List each cited source with its year in parentheses, separate the entries with commas, and end with a period.

**Step 2: Write the Notes line beneath it.** Number each note in parentheses and separate the notes with semicolons. The two lines together follow this pattern:

```
Sources: [Source 1] (Year), [Source 2] (Year).
Notes: (1) [First note]; (2) [Second note].
```

**Step 3: Match the superscripts.** A superscript is a small raised number (¹, ², ³) in the slide body that points to a note. The skill makes the pairing mandatory: every superscript must have a corresponding Notes entry. If the body carries ¹ and ², the Notes line needs both (1) and (2).

**Step 4: Run the Content Mapping checks.** Content Mapping is one part of the skill's Final Quality Checklist, which Claude works through before delivering the populated template. It has four items:

- Every template section is populated with appropriate data.
- No `[bracket]` placeholder text remains.
- All source citations are included in footnotes.
- Footnote numbers (¹²³) have corresponding Notes entries.

The bracket check applies to the footnote pattern itself. A finished slide that still reads `[Source 1]` or `[First note]` contains placeholder text and does not pass.